**Ground Rules of the Feasibility Prompt in the Claude Code Migration Kit**

The Claude Code Migration Kit, published in Anthropic's GitHub repository anthropics/code-migration-kit-with-claude-code, is a starter kit of prompts, templates and scripts for large-scale language migrations. Its first prompt, `prompts/00-feasibility.md`, runs before anything else and has no prerequisites. The user fills in two placeholders, `[target language]` and `[kit path]`, and receives a report and a verdict on the migration. The prompt asks for "a report, not code."

The repository under survey is treated as read-only. Commands that only read, such as grep, git log and line counts, are fine. Edits to the codebase and test runs are ruled out. One build is allowed, along with the typecheck if that is a separate command, because timing the current build gives the baseline. The only write the prompt permits is appending to `migration/cost-log.tsv`.

The kit's README has a limited role. Claude is told to read it and open the report by restating its six steps, one line each. After that opening index the README is "your rubric, not your evidence": it may be cited to name the step being applied, never to support a claim about the repository, and the case-study numbers it mentions do not count as estimates for this migration. The kit's other prompts are not to be run yet.

Evidence has to come from the code. Every claim carries a file path or a count that was actually gathered, and anything else is labeled an assumption. When a codebase is too big to read in full, the instruction is to sample it and say what was skipped. The analysis begins with the case for leaving the current language, drawn from pain instances in this code and not from the language's reputation.